Claude Tag accepts complex tasks that draw on several sources, requested straight from a channel in a team workspace like Slack. A team member might write: "Compile a list of outstanding action items for this week. Check the threads from the last three days in this channel, our meeting notes in Google Drive, and our open Asana tasks." Claude works through the material it has been given access to. Claude Tag is available for Team and Enterprise accounts.